**AWS Trainium2 in Anthropic's plans: a cluster for next-generation models and a faster Claude 3.5 Haiku**

Trainium2 is an AWS AI chip, and Anthropic's announcement of December 3, 2024 described two roles for it. One concerned large-scale computing capacity still being built, and the other concerned a model that customers could already try.

The capacity project was named Project Rainier. Anthropic said it was collaborating with AWS to build it as an EC2 UltraCluster made up of Trn2 UltraServers, with hundreds of thousands of Trainium2 chips in total. The company stated that the cluster would deliver more than five times the computing power, measured in exaflops, that had been used to train its then-current generation of leading AI models.

The customer-facing role was inference, meaning the running of a trained model to produce responses. Anthropic said Trainium2 enabled it to offer faster models in Amazon Bedrock, beginning with Claude 3.5 Haiku. As of that date, Claude 3.5 Haiku supported latency-optimized inference in public preview. Anthropic put the gain at up to 60% faster inference speed and said that accuracy was not compromised. On that basis it called the faster model the ideal choice for use cases ranging from code completions to real-time content moderation and chatbots.

At launch, the Trainium2-powered Claude 3.5 Haiku was offered in the US East (Ohio) Region through cross-region inference. Input tokens cost $1 per million and output tokens cost $5 per million.